**A cleanup job of ours deletes old Google Cloud KMS keys. If it removes the one Claude uses, can Anthropic restore our data or move us to a new key?**

Neither is possible, so exclude that key from the job. With customer-managed encryption keys (CMEK), Anthropic can't recover the data a key protects once that key is deleted.

Switching keys isn't a way out. After you attach a key to a Claude Platform workspace, you can't remove it from the workspace or replace it with another. The same holds once a key is added to a Claude Enterprise organization: it stays, and no other key can take its place. Before you commit in either product, make sure the key is one your team intends to keep.